A program integrity manager works for an insurer that covers low-income members in one plan and seniors in another, and the billing rules differ between them. He wonders whether he needs two separate screening setups. The fraud-detection skill in Anthropic's Claude for Healthcare plugin supports both Medicaid and Medicare.

One flag, `lob`, for line of business, does the routing. It selects the right National Correct Coding Initiative (NCCI) tables, state exclusion lists and state policy text for the line being screened. The skill's README shows the line of business as the last argument of the deterministic screening script:

```bash
node scripts/screen.js "$CLAUDE_HEALTHCARE_DATA/fraud-detection/data-cache/corpus.duckdb" 2026q3 medicaid
```

Here `medicaid` is the line of business, `2026q3` is the reference data version, and `corpus.duckdb` holds the manager's claims.